**Node.js as a prerequisite of the claude-code devcontainer feature**

Anthropic's GitHub repository anthropics/devcontainer-features contains a devcontainer feature called claude-code. A feature, in this setting, is an entry listed under `"features"` in a project's devcontainer.json file. The claude-code feature installs the Claude Code CLI globally in the dev container.

The feature has a dependency: Node.js and npm have to be available in the container. There are three ways to meet that requirement.

1. The container is built from a base image that already includes Node.js.
2. The Node.js feature is added to devcontainer.json alongside the claude-code feature.
3. Neither step is taken, and the claude-code feature is left to attempt an automatic installation of Node.js.

The third route comes with conditions. Anthropic's notes for the feature describe automatic installation as best-effort, so it is an attempt and carries no guarantee. They list the systems on which it works as Debian/Ubuntu, Alpine, Fedora, RHEL and CentOS. The version is also chosen for the user: when the feature installs Node.js by itself, it uses a compatible LTS version, which is Node.js 18.x.

The three routes differ in where Node.js comes from. In the first it arrives with the image, in the second with a separate feature, and in the third through the claude-code feature itself. In each case the purpose is the same, namely to have Node.js and npm present for a feature whose job is to install the Claude Code CLI.